**The prefix check: tracing a failure to its cause**

The prefix check is how the Claude API detects that content before a thinking block changed after Claude produced it, on preserved-thinking models such as `claude-mythos-5-1`. The offending edit lies ahead of the first block the API names. Where the API can tell, its 400 message identifies the difference: `system`, `tools`, the first message or block that differs, missing or new content, or an earlier thinking block that is missing or out of order. When no error exists, or it names no change, begin with other evidence, for instance a `prefix_binding_mismatch` entry or more output tokens.